**What /deep-research opens in Claude**

Typing `/deep-research` is one route, and the "+" button under the chat input is the other: in the Claude experience where Cowork and chat share one entry point, both lead to Research. With the button, click "+" first and then select "Research." An account on Pro, Max, or Ultra whose message box still shows "Chat" and "Cowork" options doesn't have this merged experience yet. For Team and Enterprise plans, it depends on Chat and Cowork unified being turned on.